The Delegation exercise in Claude Academy's AI Fluency Framework Foundations course, titled "Analyze tasks with an AI assistant," is done in conversation with Claude. You pick a fairly small task from your work or personal life, such as drafting an email, outlining a presentation, or planning a meeting or event. You then start a conversation with Claude and share the task. The two of you produce a simple delegation plan, a division of the work that uses both your strengths and the AI's strengths.